A user who wants to set up DataHub with Claude can have three points confirmed. Can the MCP server be reached? Does authentication work? Is the catalog accessible to Claude? Checking these points, and troubleshooting the DataHub Cloud connection, is the purpose of one item that the DataHub Cloud plugin in the Claude marketplace lists under "What's included". That item is named `datahub-setup`.